**What Claude Code checks when a plugin loads**

Circular dependencies, referenced paths that do not exist, and invalid hook or MCP configurations are what Claude Code's component-level checks look for at plugin load. Field-level checks require a present, well-formed `name` and relative paths prefixed with `./`, while semantic versioning for `version` and URL validity are examined only if those values are present. Syntax-level checks confirm valid JSON without syntax errors and with correct field types. Together the three levels make up the validation of the `plugin.json` manifest.